**Writing a runbook for our first Anthropic Terraform deployment. What sequence, and what counts as success?** *Assume the operator has already signed in with `ant auth login`.*

Four commands cover it for the Anthropic Terraform provider, which is in beta:

```bash
terraform init
terraform plan
terraform apply
terraform plan
```

`terraform init` installs the provider from the Terraform Registry, and the next two commands preview and create the resources. The final plan is your success test: it should report `No changes`.

Give the operator a failure path too. If that last plan proposes changes that nobody on your side made, treat it as a bug and report it in the provider's GitHub issues at https://github.com/anthropics/terraform-provider-anthropic/issues.